"A policy is a promise — courts hold employers to handbook promises." That warning is why a draft employment policy gets tested for commitments beyond what the company intends to deliver. Two more tests accompany it: conflict with the existing handbook, and the inadvertent creation of a contract. Some states are said to treat handbook policies as contractual, so the standard "this is not a contract" language should be added when the handbook lacks it. The three questions form Step 5, the cross-check, of `policy-drafting`, a skill in Anthropic's employment-legal plugin in anthropics/claude-for-legal.